Feeding one prompt file to Claude over and over takes a single line of Bash:

```bash
while :; do cat PROMPT.md | claude-code --continue; done
```

Here the contents of `PROMPT.md` go to Claude again on each repetition of the `while` loop. This pattern is the core concept of the Ralph Wiggum technique, an iterative development methodology built on continuous AI loops, and it is how the help command in Claude Code's Ralph Loop plugin illustrates the idea.